Before signing a contract, a partner at a wealth management firm wants to hear what another firm's leadership hopes to gain from automating back-office chores. Dave Breslin, Executive Vice President at GC Wealth, gave his view of Nevis, an AI platform for wealth management that runs on Claude. "We expect Nevis to eliminate thousands of hours of manual work across the firm," he said. He also explained where the saved time should go: "That will free up advisors to spend more time with clients and less time on routine operational tasks." Breslin's statement, quoted in Anthropic's case study on Nevis, is an expectation for GC Wealth as a whole firm. The manual work Nevis targets includes meeting notes, follow-up tasks, client emails and document search.